A language-learning chatbot should print what each reply cost. The first attempt crashed on responses that carried no cache-write details. This Python SDK code prices one Claude API request at Claude Opus 5.5's list prices per million tokens:

```python
import anthropic

INPUT_PER_MTOK = 4.00
CACHE_READ_PER_MTOK = 0.20  # the multiplier differs by model
OUTPUT_PER_MTOK = 20.00

client = anthropic.Anthropic()
response = client.messages.create(
    model="claude-opus-5-5",
    max_tokens=1024,
    messages=[{"role": "user", "content": "Quiz me on Spanish verbs"}],
)
usage = response.usage
cache_writes = usage.cache_creation
writes_1h = cache_writes.ephemeral_1h_input_tokens if cache_writes else 0
writes_5m = cache_writes.ephemeral_5m_input_tokens if cache_writes else 0
cost = (
    usage.input_tokens * INPUT_PER_MTOK
    + writes_1h * INPUT_PER_MTOK * 2.0
    + writes_5m * INPUT_PER_MTOK * 1.25
    + (usage.cache_read_input_tokens or 0) * CACHE_READ_PER_MTOK
    + usage.output_tokens * OUTPUT_PER_MTOK
) / 1_000_000
print(f"Request cost: ${cost:.6f}")
```

Both prompt-cache write counts come from `usage.cache_creation` and fall back to 0 when it is missing. One-hour writes bill at 2x the input price and 5-minute writes at 1.25x. Another model needs its own three prices. With the advisor tool (beta) or compaction enabled, sum over `usage.iterations` instead.